# Decision guide: are you ready to delete a Claude Tag session through the API?

Claude Tag keeps each piece of Claude's Slack work as a session with a transcript. Neither Slack nor the Claude admin settings can delete one thread's transcript alone, but the Compliance API can delete a session by ID, permanently. Answer these questions before you call it.

**Is the option open to you?** It requires the Enterprise plan with the Compliance API enabled, and the endpoint is in beta.

**Do you need a new key?** Not if you hold a Compliance Access Key that already has the `delete:compliance_user_data` scope, the one that deletes chats, files, projects and code artifacts. Otherwise, ask a primary owner or organization owner to create a key and select that scope.

**Is Claude still working in the session?** Deletion stops that work and discards output that isn't saved yet. Wait if you need the result.

**Did the session use self-hosted runners?** Work it hasn't pushed can be lost. Files it left on the runners aren't removed, so plan to delete them yourself.

**Are you trying to end a routine?** Session deletion is the wrong tool, since it doesn't delete a scheduled or run-once task that runs in the session. The routine can continue in a new session, or be paused or turned off. Review a channel's routines in the **Scheduled work** tab, where an Owner can delete one.

**Are you comparing controls by their audit trail?** The organization's audit log, read through the Compliance API, records workspace and Enterprise Grid disconnections and channel scope removals. It omits deletions started in Slack (a deleted channel or an uninstalled app, for example), a member's **Disconnect** in the **Home** tab, and sessions removed by the **Retention period for Claude Tag sessions** setting.